The README of typescript-lsp, the TypeScript/JavaScript language server plugin for Claude Code in Anthropic's `claude-plugins-official` repository, says to install the TypeScript language server globally via npm. The command it gives is:

```bash
npm install -g typescript-language-server typescript
```

This single command names two packages, `typescript-language-server` and `typescript`, and installs both of them globally.